The "Meeting Details with Event Subscription" guide in the partner-built Zoom plugin for Claude explains two HTTP errors from the Zoom REST API. A 404 on GET /meetings has an invalid meeting ID as its cause, and the guide's solution is to verify that the meeting ID exists. A 401 on an API call has an expired token as its cause, and the solution is to refresh the access token.